**Removing the automatic music bed and burned-in captions from Seedance videos**

To keep a voiceover free of an added music track and the picture free of invented captions, a Seedance 2.0 reference-to-video (R2V) prompt needs only two brief instructions. One covers the audio and the other covers the visuals, and each gets a sentence of its own. The exact wording is:

```
No music score. No subtitles or on-screen text.
```

This minimal directive comes from the QuickDesign skill in anthropics/claude-plugins-community, whose reference file `no-music-no-subtitles.md` says that both unwanted defaults go away once the pair is added.